A quarter's worth of vendor documents sits in one folder, and each needs the same check. The results are easier to verify if the job is bounded, which a table with a single row for each document achieves. Claude Tag runs this kind of batch review from Slack once you tell it which folder to go through and which policy to apply:

```text
@Claude go through each document in the vendor-docs folder and check it against the data-handling policy. Post a table with one row per document: what it covers, what's missing, and anything unclear.
```